A hotel-booking company calls Claude from two places: its chat assistant uses Microsoft Foundry, and its nightly review analysis runs on Amazon Bedrock. The operations lead builds one calendar of model shutdown dates and applies it to both systems.

One calendar is not enough. Anthropic's deprecation and retirement statuses and dates apply to four platforms:

- the Claude API
- Claude Platform on AWS
- Claude Models on Google Cloud (Anthropic managed)
- Microsoft Foundry

Amazon Bedrock and Claude Models on Google Cloud (Google managed) set their own schedules. The chat assistant on Foundry therefore follows Anthropic's dates, while the Bedrock job needs Bedrock's schedule tracked separately.

The names are easy to confuse. Claude Platform on AWS follows Anthropic's dates and Amazon Bedrock does not. On Google Cloud, the answer depends on whether the offering is Anthropic managed or Google managed.